The Subtext connector, a session replay product for AI agents in the Claude marketplace, lists nine privacy tools. Five of them are `privacy-create`, `privacy-delete`, `privacy-list`, `privacy-promote` and `privacy-propose`. Two carry `url` in their names: `privacy-url-list` and `privacy-url-create`. The remaining two carry `network`: `privacy-network-list` and `privacy-network-create`.